# Decision Guide: Where to Take a Claude Cookbooks Question, Bug or Idea

Anthropic's `anthropics/claude-cookbooks` repository on GitHub sends different needs to different places. This guide follows its issue guidelines.

**Is something in the repository wrong?** File a bug report. That covers a dead link or absent file, code that fails to execute properly, information that is incorrect or outdated, and missing dependencies or setup trouble.

**Do you have a usage question?** The destination depends on its type:

- For an API or SDK question, look in the Claude Documentation (docs.claude.com) first.
- For general help, join the Discord community (anthropic.com/discord).
- For a problem with a specific cookbook, open an issue that references the notebook.

**Do you have an idea for a new cookbook?** Proposals that demonstrate Claude's capabilities are welcome. The maintainers want notebooks that show API/SDK capabilities directly, address practical real-world use cases, teach clearly through problem-focused learning, and are self-contained enough to run immediately.

**Have you built a project with Claude?** The guidelines name two best places to show it: the #share-your-project channel on Anthropic's Discord and the r/ClaudeAI community on Reddit. Both are described as good for getting feedback and connecting with other developers.

**Are you ready to contribute code?** Read CONTRIBUTING.md in the repository. It holds the development setup instructions, code quality standards, pull request (PR) guidelines and testing requirements.

**Do you need help more broadly?** Three resources are listed: documentation at docs.claude.com, Discord at anthropic.com/discord, and API status at status.anthropic.com.